Rigid research processes became "adaptive, compliant agents that scale across our organization" at one healthcare company, and its chief executive credits Claude's Agent SDK with that step-change in operations. He attributes a second set of gains, namely faster execution, better alignment and a significant uplift in team productivity, to Claude Code streamlining the development workflow from end to end. The company is Heidi Health, and the account comes from its Co-Founder and CEO, Dr. Thomas Kelly, as quoted on Anthropic's healthcare solutions page.